**House style: terms to use when writing about MCP tunnels**

These rules apply to tickets, runbooks and chat messages about MCP tunnels on Claude Platform, a research-preview feature. Several parts have more than one name, so each entry gives a preferred term and the reason for it.

**Write "tunnel stack" for the pair of containers.** The pair is the proxy and cloudflared. "The stack", "the MCP tunnel stack", "the tunnel deployment" and "your deployment" are synonyms. One stack serves one tunnel. When it is copied to more hosts for availability, write that the stack is *replicated*.

**Write "proxy" in prose, and keep the exact identifier in code.** The proxy is Anthropic's routing component. Its image, Compose service and Helm container are `mcp-proxy`. Its config path in the container is `/etc/mcp-gateway/config.yaml`, and its Helm values start with `gateway.config.*`. Avoid phrases such as "the gateway and the proxy", because `mcp-gateway` and `mcp-proxy` are one component.

**Attach "outbound-only" to the connection.** cloudflared, Cloudflare's open-source tunnel connector, initiates the connection from our network. The MCP requests carried on it come from Anthropic toward our network.

- Correct: "The tunnel uses an outbound-only connection."
- Incorrect: "The tunnel carries only outbound requests."

**Name both parties when describing the tunnel edge.** The edge is the set of servers that cloudflared dials. Cloudflare operates those servers and the underlying network, and Anthropic provisions and controls the tunnel on top of them. "The edge" and "the Anthropic-operated tunnel edge" are both accepted names. Do not read the second as a claim that Anthropic runs the network.

**Do not call cloudflared an agent.** It is unrelated to a Managed Agent. Use "outbound connector" or "tunnel connector".